**Q: I run operations at a mid-sized clinic group. What is Anthropic actually pitching to healthcare organizations with Claude?**

Anthropic's healthcare solutions page (claude.com/solutions/healthcare) runs under the headline "Transform healthcare from insight to action." Its central claim is that Claude helps healthcare organizations move faster without sacrificing accuracy, safety or compliance. The promised result is stated briefly: "Less administrative work, more time with the people you serve." Anthropic addresses this to a wide range of teams, from health startups to enterprise organizations. It describes Claude as a "thinking partner" and says these teams innovate faster with it.